Getting files formatted automatically after Claude changes them is the most frequent reason people set up a hook in Claude Code. The formatter needs to run once the Edit or Write tool has been used, so the hook uses the PostToolUse event with "Edit|Write" as its matcher and your project's formatter as its command. You can confirm it works by having Claude make an edit, then looking at whether the file came out reformatted.